**Which systems does the Salesforce in Claude plugin connect to, and is it read-only?**

The Salesforce in Claude plugin has two connectors, and neither is limited to reading. With the Salesforce connector, Claude can read Salesforce data and act on it: it can summarize an account's history, update opportunities, log calls, or create follow-up tasks. The Slack connector covers deal-channel summaries and account-team threads, which the plugin's skills can both read and write. Sellers can start using the plugin once two things have happened: an admin has connected Salesforce, and the seller has signed in. By default, Claude asks the seller to approve each proposed Salesforce change before it is written.